The `usage` field, summed across requests, is how an application keeps a Resumable Messages turn within a budget. Resumable Messages is a beta Claude API feature in which a paused turn continues through further requests. Code that resumes every pause should add each request's `usage` to a running total and stop resuming once that total reaches a limit the developer chose for the turn. Request parameters cannot do this job, since `max_tokens`, `server_timeout_minutes` and the `max_uses` setting of a server tool each cover a single request and nothing beyond it.